**Decision Guide: Is Trussi AI a Fit for Your Roofing Team?**

Trussi AI, listed in the Claude marketplace, is a plugin that connects a Trussi roofing CRM to Claude. The questions below help a team judge whether to add it.

**Does your team use the Trussi CRM?** The plugin exists to bring that system into the chat, where people can find projects and customers, follow the pipeline and schedules, pull dashboards and reports, and log updates in plain language.

**Do you need financial figures?** Trussi AI can pull revenue month by month, AR/collections (accounts receivable and collections), and the performance of marketing channels. It can also review profit analysis, insurance supplements, and worksheets, which cover signed value, collected and balance due.

**Is scheduling a frequent question?** The plugin shows calendar, labor and delivery schedules, and it can do so for any one day or for a date range.

**Do you track activity or rely on saved reports?** It reads activity timelines for projects and for individual users, and it runs the reports a user has saved.

**Do you trust the developer?** This question applies whatever the earlier answers are. The Trussi AI marketplace page warns: "Only use plugins from developers you trust." Its stated reason is that Anthropic does not control which tools developers make available. Anthropic also cannot verify that those tools will work as intended, or that they won't change.